**Troubleshooting: common reports after a nonprofit rolls out Claude Team or Enterprise**

**"The Owner turned memory on, but Claude doesn't keep my context between chats."**
Memory takes two switches. The one under Organization settings > Capabilities enables it for the organization, and each person must then turn it on under Settings > Memory. Until they do, it stays off for them. Memory isn't available at all with HIPAA or public-sector agreements. Enterprise organizations should also look at their retention setting, which affects memory and should be settled before memory is enabled.

**"I deleted a chat and Claude still knows what was in it."**
Removing a chat doesn't remove what Claude remembered from that chat. The person can delete individual memories to clear the details they no longer want kept.

**"My extensions in the Claude Desktop app disappeared."**
Check whether an Owner recently turned on the desktop extension allowlist under Organization settings > Connectors > Desktop. Everything installed before the allowlist went on is removed. The Owner adds the approved extensions to the list, and staff reinstall them. This disruption is the reason to make the change at a quiet time.

**"I asked 'can I use Claude for this?' and didn't get an answer from our own rules."**
Answers from your rules come from the AI use policy lookup skill, which is part of the Claude for Nonprofits plugin. The plugin is installed by default when the nonprofit is verified, so confirm verification first. Then confirm that both Skills and Cowork are turned on for the organization, since the plugin needs them. Cowork is the mode in which you hand Claude a whole task and it works through it across your files and connected tools.